Labeling exported transcripts with their owners' email addresses takes a second request. The Claude Compliance API messages endpoint for local sessions (Claude Enterprise organizations, sessions on users' machines) skips email resolution, so every transcript response looks like this, whether or not the account still exists:

```json
"user": {
  "id": "user_01GpKpLmNoPqRsTuVwXyZaBc",
  "email_address": null
}
```

Take the `user.id` and join it against the local session list endpoint or the retrieve endpoint, `GET /v1/compliance/apps/sessions/local/{session_id}`.